A finance controller relies on several Excel add-ins and asks IT to remove an outdated local test install of Claude for Office without disturbing the rest. Anthropic's claude-for-msft-365-install plugin ships two helper scripts for clearing such a stale sideloaded (locally installed) manifest: `scripts/clear-addin-cache.sh` for macOS and `scripts/clear-addin-cache.ps1` for Windows. Each targets only one add-in's `<Id>`, and other add-ins are never affected.

```bash
./scripts/clear-addin-cache.sh --id <GUID> --apply
```

```powershell
.\scripts\clear-addin-cache.ps1 -Id <GUID> -Apply
```

The scripts make direct `rm` or registry edits and do not shell out to `office-addin-dev-settings`. The plugin's `debug` command gives the reason for avoiding that tool: "its removal path has burned us on customer calls". Excel, Word and PowerPoint should be quit before a script runs.